**Q: Need lower latency from our Claude agent. I should only be testing smaller models, right?**

No. Draw candidates from Anthropic's current model lineup both above and below the Claude model you run today. Smaller models usually start responding sooner and write faster, which makes them the obvious choice, but a more capable model sometimes finishes a task in fewer turns. For an agent, fewer turns can mean a shorter total wait.

Only measurement settles which direction wins for your workload, so time each candidate on your eval in seconds per completed task. If a larger model comes out ahead, count what it adds in cost per task against your cost limit.